On Claude Sonnet 5, `medium` effort is the cost-saving step down from the default of `high`. Effort controls how many tokens the model spends on a response. At `medium`, Claude Sonnet 5 is comparable to Claude Sonnet 4.6 running at `high` effort. This Python SDK call to the Messages API selects it:

```python
import anthropic

client = anthropic.Anthropic()

response = client.messages.create(
    model="claude-sonnet-5",
    max_tokens=4096,
    messages=[{"role": "user", "content": "Compare two approaches to caching database queries"}],
    output_config={"effort": "medium"},
)
```